**Separate contexts, one channel back**

When a case-study picker reads a library of hundreds of files, that volume stays in the picker's context and out of the coordinator's. Claude Managed Agents (beta) achieves this by running each subagent of a coordinator session in a separate context, equipped with just the tools defined for it. A researcher, a picker and a pricing modeler therefore do their work apart from each other. The finished result travels from each of them to the coordinator by way of `send_to_parent`.